A sales manager has written instructions that make Claude produce call summaries in her preferred format. She wants to load them into the Claude app and have her IT admin push them to all twelve reps. Anthropic's guide to creating Skills, dated November 19, 2025, says the first part is possible and the second is not.

In Claude.ai (the Claude apps), a custom skill, meaning custom instructions defined in a SKILL.md file, is added in Settings. Custom skills require a Pro, Max, Ultra, Team or Enterprise plan with code execution enabled. According to the guide, skills uploaded there are individual to each user. They are not shared organization-wide and cannot be centrally managed by admins. Her upload therefore applies to her own account only, and any rep who wants the skill has to add it in their own Settings.